# Troubleshooting the List Academy Enrollments endpoint

These entries cover `GET https://api.anthropic.com/v1/organizations/academy/enrollments` in the Claude API. The endpoint lists Academy Enrollments, each of which shows one member's progress in one Claude Academy course.

**The request does not return a list.** Start with the kind of organization, because the endpoint exists for Claude Enterprise organizations alone. A Claude Platform (Claude Console) organization has no access, and enabling HIPAA readiness also rules an organization out. Next, check the credential, which must be an Admin API key that has the `read:academy` scope. Finally, compare the headers with this form:

```
Authorization: Bearer $ANTHROPIC_API_KEY
anthropic-version: 2026-10-21
```

The key goes in `Authorization` after the word `Bearer`. The version header is optional.

**Only some enrollments appear.** One 200 response is one page, with 20 items by default. Beside the `data` array of enrollments sits `next_page`, a string or null. A string value belongs in the `page` query parameter of the following request. The list also covers only current members' enrollments that count toward the organization.

**The completion count is always zero.** The code is probably treating `status` as plain text. It is an object with a `type` key, as in `{"type": "enrolled"}`, so the test must look for `completed` in `status.type`. An unfamiliar `type` value should count as not completed.

**Records are joined on the wrong ID.** The prefix shows what an identifier refers to. `acen_` marks an enrollment (`acen_01HXYZABCDEFGH`), `acco_` marks a course (`acco_tk9do23ky8ac`), and `user_` marks a user.